# Code Review: An Incomplete MCP `tools/call` Request

**Context.** The client targets Model Context Protocol (MCP) version 2026-07-28 and calls a `searchFlights` tool. The tool's `inputSchema`, which describes its inputs, lists `"required": ["origin", "destination", "date"]`. The submitted message:

```json
{
  "jsonrpc": "2.0",
  "id": 1,
  "method": "tools/call",
  "params": {
    "name": "searchFlights",
    "arguments": { "origin": "New York", "destination": "Barcelona" }
  }
}
```

**What is right.** The JSON-RPC 2.0 envelope is fine, the method is correct, and `name` and `arguments` are placed inside `params`, where they belong.

**Comment 1: `date` is missing.** An MCP tool is a callable interface defined by a schema. It performs one operation with typed inputs and outputs, and validation relies on JSON Schema. The `arguments` of a call conform to `inputSchema`, and these do not, because a required property is absent.

**Comment 2: there is no `_meta`.** Under 2026-07-28, each request states the protocol version and the client capabilities in `_meta`. For `tools/call`, that object goes in `params` next to `name` and `arguments`, with keys prefixed by `io.modelcontextprotocol/`. The revision below also identifies the client through `clientInfo`.

```json
{
  "jsonrpc": "2.0",
  "id": 1,
  "method": "tools/call",
  "params": {
    "name": "searchFlights",
    "arguments": {
      "origin": "New York",
      "destination": "Barcelona",
      "date": "2027-06-15"
    },
    "_meta": {
      "io.modelcontextprotocol/protocolVersion": "2026-07-28",
      "io.modelcontextprotocol/clientInfo": { "name": "example-client", "version": "1.0.0" },
      "io.modelcontextprotocol/clientCapabilities": { "elicitation": {} }
    }
  }
}
```

**Comment 3: make the request builder general.** Calls to other tools have the same shape and differ in `name` and `arguments`, so one function can build them all.

**Comment 4: the response side.** The same protocol version puts a `resultType` field on every result, for instance `"resultType": "complete"`, so the result handling should expect it.